# Four mistaken beliefs about the project tags Admin API

Project tags are labels on claude.ai projects, such as `team` set to `legal`, that let a Claude Enterprise organization group its usage and cost. The Admin API lets the organization's own systems read and set them. Each belief below sounds reasonable and is wrong.

**"An administrator has to switch the API on first."** There is no setting and no opt-in. A Claude Enterprise organization that is eligible has access already.

**"No opt-in means that every Claude Enterprise organization can use it."** The Admin API for project tags is a beta, identified by the beta header `ce-project-tags-2026-10-09`, and it is limited to eligible Claude Enterprise organizations. The Claude Help Center article "Track spend by cost code with project tags" explains eligibility. A Claude Console organization uses a different tool: it breaks down cost by workspace with the Usage and Cost Analytics API.

**"Only IDs that start with `claude_proj_` work."** That prefix marks a classic project, which bundles chats. A project in the new projects experience, which is one ongoing conversation in which Claude coordinates related work, has an ID that starts with `chan_`. The project tag endpoints take either ID in the same position. Both kinds are supported, though individual projects can still be excluded. For example, a project protected with trusted devices returns a `404` error.

**"If my project isn't one of the named exclusions, a `404` can't happen."** The named cases are projects protected with trusted devices, deleted projects, other organizations' projects, and projects that claude.ai creates for a feature of its own. Those cases are examples, and requests for other projects can return `404` as well. Code that filters out the named cases before calling the API still needs a path for that error.